**Worked example: one user's day under a deny-by-default policy in Claude Desktop on 3P**

An administrator adds this `toolPolicy` to a `managedMcpServers` entry. The server is not a marketplace plugin's own server, and `list_reports` is an example tool name.

```json
"toolPolicy": { "*": "blocked", "list_reports": "allow" }
```

This deny-by-default form is supported, in Code sessions as well. On a marketplace plugin's own server it would fail, because the wildcard `"blocked"` would outrank the exact `"allow"`.

Priya works on macOS with Claude Desktop 20.12914.0, in Auto mode in the Claude tab.

1. She looks for the server's `delete_report` tool, which she had approved earlier. The wildcard blocks it, so it is gone from Claude's session, and connector settings mark it as blocked by her organization. Her grant doesn't help: managed policies outrank user grants, and the desktop host process enforces them, not just the prompt UI.
2. She asks Claude to save a skill, open a folder by its path, and create a scheduled task. On macOS and Linux, the safety classifier decides these instead of a prompt, as it does for changing or deleting a scheduled task.
3. She asks Claude to start that task immediately. Since version 20.12914.0, the classifier decides this too.
4. The scheduled run tries to pause its own task. From the same version, the classifier handles that.
5. The run tries to delete a scheduled task. Here it asks first, as scheduled runs still do before creating, changing or deleting one.

Her organization's `"ask"` and `"blocked"` policies stay in force at each step.